**`~/.claude/projects/` and workflow run scripts**

`~/.claude/projects/` contains the session directories where Claude Code writes the script for each dynamic workflow run, meaning the JavaScript Claude wrote to coordinate subagents. The exception is a run that Claude starts from a script file's path; in that case Claude Code doesn't write this copy. When a run starts, Claude is given the script's path, so asking Claude is enough to find it. With the file open, you can read the orchestration, diff it against the script from an earlier run, or change it and have Claude relaunch from your edited version.